**Q: Can I skip the "Everyone else" row when setting up Claude Code group configurations? Won't unmatched people just keep the org-wide settings?**

In their local sessions, they won't. Once your Enterprise organization is in group-based mode, members who match no group configuration depend on the catch-all. Without one, their local sessions receive no server-managed settings, although any endpoint-managed settings (those deployed directly to the device, for example through MDM) still apply.

To set the catch-all, go to **Organization settings > Claude Code > Managed settings** on claude.ai, click **Set** on **Everyone else**, and add JSON. Pasting in your organization-wide configuration leaves those members with what they have today. Group configurations aren't available yet with HIPAA enabled.